Claude's batch processing feature accepts a group of Messages API requests, works through them asynchronously and produces one result for each request. Once a batch has ended, Python SDK code reads its output by iterating over `client.messages.batches.results(batch_id)`, where `batch_id` is the ID of that batch. Every pass through the loop supplies one entry.

```python
client = anthropic.Anthropic()
for entry in client.messages.batches.results(batch_id):
    print(entry.custom_id, entry.result.type)
```